A `global.anthropic.` model ID places no region or route limit on automatic model switching in Claude Desktop on third-party (3P). In version 20.10192.0 or later, work on such a model can continue on any ID in the `inferenceModels` list, whichever region or gateway route that ID names. This holds in both switching cases: when the model is overloaded and when it leaves the list. Overload switching affects only scheduled task runs, project chats, and the other chats and tasks of a project that has a project chat.